Claude's crisis support resources, meaning the crisis helplines and digital safety plan that Claude may show in a banner or a response, are not meant for medical emergencies, active injuries, or situations of immediate physical danger. A person in one of those situations should contact emergency services instead, such as 911 in the US and Canada or 112 in much of Europe, or go to the nearest emergency room.